**Credential changes for TypeScript cloud platform clients**

*We call Claude through Bedrock and Vertex with the TypeScript packages. Anything auth-related to check when going to v1 (API version `2026-10-21`)?*

Three things changed in TypeScript SDK v1.

First, each platform client accepts only its platform's credentials. Hand the AWS, Bedrock or Foundry clients, or `AnthropicVertex`, a credential option they don't authenticate with, and they throw an `AnthropicError`. `AnthropicGoogleCloud` behaved that way already. Each constructor's doc comment lists what it rejects.

Second, `apiKey: null` now clears the key on the AWS and Bedrock clients, which then sign requests with AWS credentials.

Third, `AnthropicBedrock` stores its key in `client.apiKey`. v0 held it in `client.authToken`, so update code that reads that property.